**Finding a conversation when you forget the title's word order**

You may remember the words in a Claude Code conversation's title without remembering their sequence. From January 5, 2027, the order stopped mattering: typing "tests database" finds a conversation called "database tests". This matching on a title's words in any order arrived with Claude Code 2.1.359, in the search of the `/resume` command.